**After a `pause_turn` from the Claude API, should I throw away the partial response and send my original prompt again?**

Keep it. A `stop_reason: "pause_turn"` response means the loop that Anthropic runs for server tools (such as `web_search` or `code_execution`) hit its iteration limit before Claude was done. The way to resume is to re-send the conversation with the paused response included, which lets the model continue from where it left off. Suppose a user asked for a comparison of several products and the turn paused mid-research: your next request contains the user's message and the paused assistant response. You don't construct `tool_result` blocks for the server tools, because Anthropic executes them.